Async tools are switched on for a Claude Managed Agents (beta) session through its creation parameters. A Rust developer adds one line to the `SessionCreateParams` chain, calling `.async_tools(...)`. Its argument is `BetaManagedAgentsSessionAsyncToolsParams::enabled()`, a value whose type comes from the same module as `SessionCreateParams` itself, `anthropic::types::beta::sessions`.

```rust
let params = SessionCreateParams::builder()
    .agent(&agent_id)
    .environment_id(&environment_id)
    .build()
    .async_tools(BetaManagedAgentsSessionAsyncToolsParams::enabled());
let session = client.beta().sessions().create(params).await?;
```